**Dropping the Claude in Chrome instructions while keeping browser tools**

In VS Code, the Claude Code extension can be kept from inserting the Claude in Chrome instructions into a session's messages, without losing access to the browser tools. Claude Code version 2.1.314 made this possible by extending what an existing variable does. The variable's name is:

```
CLAUDE_CODE_DISABLE_CFC_PROMPT
```